Model support for structured outputs (JSON outputs through `output_config.format` and strict tool use through `strict: true`) on the Claude API covers these families:

- Claude Fable 5, 5.1 and 5.2
- Claude Mythos 5, 5.1 and 5.2
- Claude Opus 5.6, 5.5, 5 and 4.8
- Claude Sonnet 5.6, 5.5 and 5
- Claude Haiku 5.5 and 4.5
- The earlier Claude Opus 4.7, Opus 4.6, Sonnet 4.6 and Opus 4.5

One exception applies: in a CMEK organization, Claude Fable and Claude Mythos models do not offer structured outputs.